**Chat message counts dropped after we turned on Chat and Cowork unified. Are people chatting less?**

Not necessarily. In the List User Activity endpoint (`GET /v1/organizations/analytics/users`, for Claude Enterprise organizations, with a `read:analytics` API key), `chat_cowork_unified_metrics.chat.message_count` counts the chat messages sent while members had Chat and Cowork unified turned on. That setting puts Cowork's features inside claude.ai chat. A chat can begin counting as a Cowork session partway through, for example once Claude runs code or edits a file in it. Messages after that point can then be counted in `chat_cowork_unified_metrics.sessions.message_count` instead. Because of that shift, don't compare the unified chat figure directly with `chat_metrics.message_count`.